**When a new `remoteFileDownloads` value takes effect**

`remoteFileDownloads`, available in Claude Desktop 5.1231.0 or later, sets which files users can download from an SSH host or from a Code session in WSL. When its value changes through device management, the Enterprise Admin Console, or a bootstrap server, Claude Desktop applies the new value without a relaunch. Users therefore don't have to quit and reopen the app for a change from one of those three sources to apply.